**Q: Hi all, I'm new here! I was told we have "Claude Platform on AWS" and was handed a workspace ID. Where does that go in my PHP code?**

It goes to `Anthropic\Aws\Client`, the Anthropic PHP SDK's client for Claude Platform on AWS. This client is available in beta. You can supply the workspace in either of two ways. The first is the named constructor argument `workspaceId`:

```php
// $workspaceId holds the ID that you were given
$client = new \Anthropic\Aws\Client(workspaceId: $workspaceId);
```

The second is to set the `ANTHROPIC_AWS_WORKSPACE_ID` environment variable.

Install the `aws/aws-sdk-php` package too, since this client requires it as a soft dependency. The classes under `Anthropic\Bedrock` are for Amazon Bedrock, which the SDK treats as a separate platform from Claude Platform on AWS.